**When does `./plugins/formatter` resolve?**

Claude Code can follow a plugin path like `./plugins/formatter` only if it holds the files of the marketplace that lists the plugin. Whether it does depends on how the marketplace is fetched, which is set by the marketplace source. Four types give Claude Code those files: `directory`, `file`, `git`, and `github`. A marketplace whose source type is `settings` can't use this kind of entry, called a relative path plugin source, because Claude Code rejects it outright.